A scheduled task in the unified Claude experience (chat and Cowork brought together) stores a name, instructions and run content, and a Claude Enterprise organization can have all three encrypted with its own key. That key can likewise protect Claude Code CLI data with its message content, Cowork in Claude Desktop, Claude in Chrome, the Claude Science beta, and Office agents such as Claude for Outlook. This coverage comes from setting up CMEK, short for customer-managed encryption keys.